A newly promoted engineering manager finds that much of her week goes to work around the code instead of the code itself: morning status updates, reviewing changes, writing up design choices, following up after outages, and keeping docs current. She wants one add-on for Claude that is aimed at all of it.

The Claude plugin marketplace lists a plugin called Engineering, at claude.com/marketplace/plugins/engineering. Its listing describes it this way: "Streamline engineering workflows — standups, code review, architecture decisions, incident response, and technical documentation." Those five areas match the chores on her list. The listing page has an "Add to Claude" link, which opens in a new tab, and it gives example prompts for four of the areas: code review, architecture decisions, incident response and standup summaries.